An online shop's support bot learns mid-chat that a coupon has been withdrawn. The developer slips a note into the customer's next turn, but worries what happens when the customer insists on the discount.

The role decides priority on the Claude Messages API. On models that support mid-conversation system messages, such as `claude-opus-5-6`, Claude follows instructions in `user` messages but treats them as the end user's words. A `system` message is read as coming from the operator, meaning the application's developer, and it takes precedence when the two conflict. A constraint that must hold against the customer's request belongs in the `system` role:

```json
{"role": "system", "content": "The spring coupon is withdrawn. Do not offer it."}
```

Appending this to `messages` gives operator-level priority. It also avoids the prompt cache miss that editing the top-level `system` field would cause.